**I assumed GitHub was required for the cloud cost anomaly setup in Claude Cowork. Do I really need to connect it?**

You don't. Of the three connectors in Claude Cowork's cloud cost anomaly workflow, GitHub is the one marked optional; the other two are Snowflake and Datadog. What GitHub adds is a view of code changes: Claude can look at what was merged into the service that owns the spend around the date the spend changed. Connect it if you want Claude to check merges as a possible cause of a cost jump, or leave it out and run the workflow with the remaining connectors and your working folder.